**How many tokens does an installed Claude Code plugin eat per session?**

Check from your shell with `claude plugin details`, passing the installed plugin's name:

```bash
claude plugin details <name>
```

Two parts of the output answer the question. The `Always-on` line gives the number of tokens that the plugin adds to every session where it's enabled. The per-component rows break things down further and show which skill or agent contributes the most.

This is a terminal command rather than a slash command, so you run it in your shell. For example, `claude plugin details commit-commands` reports on the `commit-commands` plugin if you have it installed.